For an astronomy club, a volunteer maintains a Python script that asks Claude Opus 5.6 for an observing schedule. The console sits blank during reasoning, and members assume that the script froze.

Thinking titles, in beta on the Messages API, give the console something to print: short status lines streamed while Claude thinks. In the Python SDK, the call is `client.beta.messages.stream(...)`, with the beta name in `betas` and `"display": "titles"` inside `thinking`.

```python
import anthropic

client = anthropic.Anthropic()

with client.beta.messages.stream(
    model="claude-opus-5-6",
    max_tokens=16000,
    betas=["thinking-display-titles-2026-12-01"],
    thinking={"type": "adaptive", "display": "titles"},
    messages=[
        {"role": "user", "content": "Plan a four-hour winter observing session."}
    ],
) as stream:
    for event in stream:
        match event.type:
            case "thinking":
                print(event.thinking, end="", flush=True)
            case "text":
                print(event.text, end="", flush=True)
```

Events of type `"thinking"` carry the titles in `event.thinking`, and events of type `"text"` carry the answer in `event.text`. Each title already ends in a newline, so `end=""` avoids blank lines.